A greenhouse climate-control company wants agent work kept in its own corner of the repository, under whatever task names come up, while the production line of code stays untouched.

Self-hosted Claude Managed Agents handles this with a prefix entry. In the settings file, `git.allowed_push_refs` lists the branches that agents may push to, and an entry ending in `/` covers every branch below it:

```yaml
git:
  allowed_hostnames:
    - github.com
  allowed_push_refs:
    - refs/heads/agent/
```

With this entry, a push to `agent/fix-tests` is allowed, while a push to `main` is not. The company doesn't have to name each task branch in advance.

The prefix also sets the reach of force pushes. Agents can force push to any branch it matches, possibly erasing history, and only the Git host can block that. Valuable branches under `agent/` should be protected there.